**I'm on the HIPAA compliance card in the Claude Console, but I can't accept the agreement yet. What am I missing?**

The steps unlock in order, each becoming available once you have downloaded the prior document. Download the Business Associate Agreement (BAA) and the HIPAA Implementation Guide, and then accept the agreement. Whoever accepts must do so as an authorized legal representative of the organization.

Your enablement of HIPAA readiness is tied to the exact BAA version that you downloaded, so that is the version to review. Do the review before accepting, because an administrator can't turn the configuration off afterward.